**Q: A colleague told me the S&P Global tear-sheet skill caps Claude at six data calls per company to keep things lean. True?**

No, there is no such cap. Each audience reference file of the tear-sheet skill (S&P Global plugin, anthropics/financial-services) includes a query plan with 4-6 data retrieval steps, which may be where the number came from. The skill calls those steps "starting points, not rigid constraints" and tells Claude to prioritize data completeness over minimizing calls.

In practice, Claude executes the plan as written, using whichever S&P Global tools match the data needed. It can go beyond the plan when results are incomplete, by trying alternative tools or narrower queries.